**Exercise: Require Consent Before `send_email` Runs**

**Setup.** You are using the Anthropic Go SDK's beta tool runner (`BetaToolRunner`, with tools built by the `toolrunner` package) to let Claude call a `send_email` tool on the Claude API. A person must be able to say no to each email. Evaluate three proposals.

- **A.** On seeing an unwanted call, modify `runner.Params`.
- **B.** Check approval in the tool's handler function, after `sendEmail` returns.
- **C.** Check approval in the handler, as its first statement.

**Answer.** Proposal A fails because edits to `runner.Params` apply to later requests only and cannot block a call Claude already made. Proposal B asks after the email has left. Proposal C is correct: the gate belongs inside the handler, before the work.

**Solution code.** `approved` and `sendEmail` are functions you supply.

```go
type SendEmailInput struct {
    To string `json:"to" jsonschema:"required"`
}

handler := func(ctx context.Context, input SendEmailInput) (anthropic.BetaToolResultBlockParamContentUnion, error) {
    if !approved(input.To) {
        return anthropic.BetaToolResultBlockParamContentUnion{}, fmt.Errorf("denied by the user: %s", input.To)
    }
    if err := sendEmail(input.To); err != nil {
        return anthropic.BetaToolResultBlockParamContentUnion{}, err
    }
    return anthropic.BetaToolResultBlockParamContentUnion{
        OfText: &anthropic.BetaTextBlockParam{Text: "sent to " + input.To},
    }, nil
}

sendEmailTool, err := toolrunner.NewBetaToolFromJSONSchema("send_email", "Send an email", handler)
```

Denial and send failure both return the empty union plus an error. Only success returns text with a `nil` error.

**Follow-up 1.** *`approved` records its decisions in a plain shared map. Is that acceptable?* Not without synchronization. Handlers belonging to the same turn run concurrently, and the gate must be safe under parallel calls.

**Follow-up 2.** *A teammate wants to drop `MaxIterations` now that calls can be denied.* Leave it in place. It is the setting that bounds the tool use loop, and that applies equally when handlers answer with denial errors.